`establishedDate` is a Schwab account's date opened, according to the Schwab read rules in Anthropic's Claude for Financial Advisors plugin. Two tools return it: `schwab-as-list-accounts` and `schwab-as-list-profiles`. A different field, `linkedToMasterDate`, records when the account was linked to the firm's master account, which is not the date it was opened. Since `schwab-as-list-account-owners` returns only `linkedToMasterDate`, the rules have Claude read the date opened from `schwab-as-list-accounts`.